# Decision guide: artifact metadata or artifact content?

The Claude API compliance endpoints offer two ways to look at an artifact version. `GET /v1/compliance/apps/artifacts/{artifact_version_id}` returns facts about the version, and its sibling `/content` endpoint returns the text. The choice depends on the question you are asking.

**You need to read or process the text.** Use `/content`. The metadata endpoint does not return the artifact text.

**You need to know what kind of artifact it is.** Use the metadata endpoint and read `artifact_type`. The value resembles a MIME type, for instance `application/vnd.ant.code`. It can also be null, so sorting by type needs a case for artifacts without one.

**You need to find duplicates or compare against known hashes.** Metadata is enough. The `md5` and `size_bytes` values are both calculated from the UTF-8 encoding of the text, which is what allows a DLP (data loss prevention) consumer to dedupe or match hashes without downloading every artifact.

**You need to confirm that downloaded text corresponds to a version.** Use both endpoints. Take the `content` field from the `/content` response, encode it as UTF-8, compute its MD5 in lowercase hex, and compare the result with `md5` from the metadata. The two are defined to match.

**You are unsure whether metadata covers your case.** Check your question against the fields of a 200 response: `id`, `artifact_type`, `claude_chat_id`, `created_at`, `md5`, `size_bytes`, `title` and `version_id`. If those eight fields answer it, the content download can be skipped.